A hobbyist working through old olympiad papers in the evening finds that a problem worth 7 points falls apart in one line under his reading of an ambiguous phrase. Another reading looks much harder, and he has to decide which to write up.

Pattern 60 of the verifier patterns in the math-olympiad plugin (anthropics/claude-plugins-official, file `verifier_patterns.md`), named "Easiest-interpretation trap", is run by asking one question: "under which reading is this a real problem?" If an interpretation makes the problem a one-liner and the problem is worth 7 points, the solver has probably chosen wrong.

The pattern's instruction is to solve the hard reading and to note the easy one only as a remark. The hobbyist therefore writes his proof for the harder interpretation and mentions the one-line version briefly beside it.